**Viewing the installation settings of a plugin from Go**

To review the installation settings attached to one organization plugin, a program sends GET to /v1/organizations/plugins/{plugin_id}/installation_settings. The answer is a page of `anthropic.BetaPluginInstallationSetting` items, delivered in Go as `*pagination.PageCursor[anthropic.BetaPluginInstallationSetting]`. The plugin is identified by its ID, passed as a string after the context. Anthropic's Go SDK provides this request as a beta method, `List`, on `client.Beta.Organization.Plugins.InstallationSettings`.

```go
client.Beta.Organization.Plugins.InstallationSettings.List(
    ctx context.Context,
    pluginID string,
    params anthropic.BetaOrganizationPluginInstallationSettingListParams,
) (*pagination.PageCursor[anthropic.BetaPluginInstallationSetting], error)
```